Conversation history counts when the Claude API checks Model Context Protocol (MCP) server names on Claude Opus 5.6 and Claude Sonnet 5.6. With the beta MCP connector in the Messages API, earlier turns that a developer resends can include records of MCP tool calls, and the server names in those records are examined as well. The limits that a name has to meet are stated in the message of the 400 response, which carries the code `mcp_server_name_invalid`. For renaming a server mid-conversation, each of the two models has a migration guide to follow. The resent records in question are `mcp_tool_use` blocks.